**`split` on XML tags: parsing a chain-of-thought response**

Python's string method `split` is how the Claude Cookbook guide "Text to SQL with Claude" (September 23, 2024) takes Claude's response apart. The response text, `result`, holds reasoning in `<thought_process>` tags and a query in `<sql>` tags. Splitting on the opening tag and taking index `[1]`, then on the closing tag and taking index `[0]`, leaves the content in between, and `strip()` trims the whitespace. The guide's `run_sql` helper, which executes a query against the database, receives only the extracted SQL.

```python
thought_process = result.split("<thought_process>")[1].split("</thought_process>")[0].strip()
sql = result.split("<sql>")[1].split("</sql>")[0].strip()
query_result = run_sql(sql)
```